The **Tags** entry in the **+** menu is where users of Claude Desktop on 3P add a usage tag (beta, an admin-defined cost label) to a chat or session. This needs Claude Desktop 19.28495.1 or later and a tag that the administrator allows on chats and sessions. To change a tag afterward, users select it in the title bar. The new value applies from their next message, or from a later one if Claude is still working. A Code session's tags can't be changed once the session has started.